The fingerprints don't match. A developer at a seed supplier printed the SHA-256 value for her new authority file, and the value her manager copied after uploading is different. Claude already answers warehouse questions through the same connection, and the manager offers to clear the whole list and start over.

Clearing the list would cause an outage. On an MCP tunnel in Claude Enterprise, revoking a certificate authority (CA) that is in use makes requests fail. The Owner revokes only the row just added and adds `ca.crt` again with **Add certificate**.

The comparison itself follows every addition: the Owner copies the full fingerprint from the new row, and the developer checks it against her local output.

```bash
openssl x509 -in ca.crt -noout -fingerprint -sha256 | cut -d= -f2 | tr -d : | tr A-F a-f
```